# Questions and answers on driver results and state reports

These answers cover custom drivers for the browser toolset, a beta feature of Anthropic's Python and TypeScript SDKs. A driver operates the browser for Claude, its members are the callable operations, and its state report feeds the `browser_state` block.

**Why did `list_tabs` produce no text of its own?** Tab members are answered by the `browser_state` block alone. The driver still returns a list of tab entries from `list_tabs`, a single entry from `new_tab` or `switch_tab`, and nothing from `close_tab`.

**What does Claude see when `find` returns an empty string?** It sees `(empty)`. The same holds for `read_page`, `get_page_text`, `read_console`, `read_network` and `javascript_exec`, whose non-empty strings are shown as returned.

**Can a click add a note?** Yes, an action such as `left_click` may return one line. It appears in its own text block after the short confirmation, for example `Clicked.`

**Is the state report skipped when a call fails?** No. `_browser_state` (`browserState` in TypeScript) is called after any call that returns a result, whether it succeeded, failed or was refused. It returns all open tabs, plus `state_changes` holding opened tabs, download events, blocked navigations and dismissed native dialogs since the last report.

**What if the state report itself throws?** The SDK raises `ToolsetUsageError`, even when the original exception was a `ToolError`. The run stops, Claude reads nothing, and the error propagates to whoever called the tool runner or `tool_result` (`toolResult`). Configuration errors, SDK misuse during a call and calls after `close` trigger it too.

**Are tab URLs sanitized?** Only lightly: control characters become spaces, the ends are trimmed, and the length is capped at 4,096 characters. The URLs are not parsed, so credentials, `file:` paths and `data:` contents get through.